A board-game publisher runs a rules helper. Every request carries the same rulebook followed by a different one-off player question. The developer wants to decide for himself exactly which part of the request is marked for reuse.

Claude API prompt caching has two styles. Automatic caching, the recommended one, uses a top-level `cache_control` and caches the last cacheable block. Manual cache control puts `cache_control` on specific content blocks instead, and it is the choice when fine-grained control is needed. Here he marks the rulebook block directly.

In the TypeScript SDK, with `rulebook` and `question` as strings:

```typescript
const response = await client.messages.create({
  model: "claude-opus-5-6",
  max_tokens: 16000,
  system: [
    { type: "text", text: rulebook, cache_control: { type: "ephemeral" } },
  ],
  messages: [{ role: "user", content: question }],
});
```

The request has no top-level `cache_control`; the marker lives inside the chosen block.